**Checking, closing or removing a Managed Agents session in Python**

To learn whether a Claude Managed Agents (beta) session is `idle`, `running`, `rescheduling` or `terminated`, fetch it with the Python SDK and read `.status` on the result:

```python
retrieved = client.beta.sessions.retrieve(session.id)
print(retrieved.status)
```

Closing the session to further events while keeping its history is done by archiving:

```python
client.beta.sessions.archive(session.id)
```

Erasing its record, events and sandbox for good is done by deleting:

```python
client.beta.sessions.delete(session.id)
```

A `running` session must first be interrupted and reach `idle` before either of the last two calls.